A treasury analyst wants current holdings for three of her company's wallets and has no need for their transaction history today. In Tres Finance, both of those choices map to variables of the GraphQL `triggerCommit` mutation, which starts on-chain data collection (a "commit"). The `tres-data-collection-commit` skill in the TRES Finance plugin for Claude Code sets them as follows:

| Variable | Value |
|---|---|
| `balancesOnly` | `true` for balances only, `false` for full data collection |
| `internalAccountIds` | `null` for all wallets, or an array of wallet IDs |

Full data collection means transactions plus current balances. For her request, `balancesOnly` is `true` and `internalAccountIds` holds the IDs of the three wallets she picked. A teammate onboarding the whole org with complete history would instead get `balancesOnly` set to `false` and `internalAccountIds` set to `null`.